`bedrock.NewMantleClient()` is the Go SDK function behind SigV4-signed calls to Claude on Amazon Bedrock's `bedrock-mantle` endpoint. SigV4 is AWS's request-signing scheme, and the standard SDK client can't apply it on this endpoint. Each of the other languages has a counterpart to the Go function:

| Language | SigV4-capable entry point |
| --- | --- |
| Go | `bedrock.NewMantleClient()` |
| Java | `BedrockMantleBackend` |
| C# | `AnthropicBedrockMantleClient` |
| Rust | `bedrock_mantle::Client` |
| PHP | `MantleClient` |
| Ruby | `Anthropic::BedrockMantleClient` |